An auction house noticed gaps in its catalog essays: whole descriptions were missing where two Claude replies had been joined. Its code glued the text of a cut-off reply to a follow-up request saying "Please continue from where you left off." The gaps began after the team turned on a beta option in its Claude Messages API requests.

That option is Resumable Messages (beta), under which one turn can span several requests. It changes what a truncated response holds: the incomplete block is left out of `content`. Home-made stitching collects text from `content`, so the unfinished block never reaches the joined essay, and text can be lost.

For requests that enable Resumable Messages, the right fix is to drop the manual continuation and follow the feature's own resume-a-turn procedure. The manual re-prompting pattern remains an option for `max_tokens` truncation on requests that do not enable the beta.